The `agent.custom_tool_use` event is what an agent in Claude Managed Agents emits when it calls a custom tool, meaning a tool that the developer's application runs. On receiving the event, the application reads its `evaluated_permission`. Only if the call is allowed does the application run the tool, and it then returns the output in a `user.custom_tool_result` event. The event arriving is not by itself a reason to execute the tool.